Firmware tooling at a drone-survey company posts flight logs to Claude through a small hand-written HTTP function. The developer copied its headers from an older integration, including one for a key and one for the workspace, and now the company has moved to Google Cloud billing.

For Claude Models on Google Cloud (Anthropic managed), the Anthropic-operated Claude API reached through a Google Cloud project, both of those headers come out. The workspace ID is part of the request URL, so `anthropic-workspace-id` isn't sent. There are no API keys on the platform, so `x-api-key` isn't sent either. A Google access token authenticates the call:

```
Authorization: Bearer <Google access token>
```

The URL differs from the Claude API's and should be taken from the platform's docs page. Request bodies, responses, streaming and the `anthropic-version` and `anthropic-beta` headers stay as they are on the Claude API.